# Decision guide: notification or input-required result in MCP 2026-07-28

A Model Context Protocol (MCP) server on version 2026-07-28 has different messages for announcing a change and for pausing a request. The situation decides which one fits.

**The set of tools on offer has changed.** Send a `ToolListChangedNotification`. This optional server-to-client message consists of `jsonrpc: "2.0"`, the method `notifications/tools/list_changed` and optional `params` of type `NotificationParams`:

```json
{
  "jsonrpc": "2.0",
  "method": "notifications/tools/list_changed",
  "params": {
    "_meta": { "io.modelcontextprotocol/subscriptionId": "listen-1" }
  }
}
```

It goes only to a client that asked for it with the `toolsListChanged` filter field, and only on that client's `subscriptions/listen` stream. The example names the subscription in `_meta`.

**A request cannot be completed without something from the client.** Use the Multi Round-Trip types. The server returns an `InputRequiredResult` to say that additional input is needed, describes what the client must fulfill in an `InputRequests` map, and gets the client's results as an `InputResponses` map. The result MUST contain at least one of `inputRequests` or `requestState`.

**The server is shedding load.** An `InputRequiredResult` can omit `inputRequests` and carry only the `requestState` string, which still satisfies the at-least-one rule:

```json
{
  "resultType": "input_required",
  "requestState": "eyJwcm9ncmVzcyI6IjUwJSIsInN0YXRlIjoicHJvY2Vzc2luZyJ9"
}
```

| Situation | Message | Condition |
|---|---|---|
| Tool list changed | `ToolListChangedNotification` | Client requested `toolsListChanged` on a listen stream |
| Client input needed | `InputRequiredResult` with `inputRequests` | `requestState` may accompany it |
| Load shedding | `InputRequiredResult` with `requestState` | No `inputRequests` needed |